Five minutes is the minimum client request timeout to configure when rereading a very large local session transcript oldest first through the Claude Compliance API. Sending a smaller `limit` to `GET /v1/compliance/apps/sessions/local/{session_id}/messages` cannot be counted on to prevent the failure that prompts this reread. That failure is the 400 for a transcript page too large to read, carrying the error code `transcript_page_read_limit_exceeded`.